**Q: What goes in `type` for an MCP server on the Claude API? I tried guessing `"sse"` because my endpoint ends in `/sse`.**

Set it to `"url"`. For the MCP connector, the beta Messages API feature that connects to remote Model Context Protocol servers, `url` is currently the only supported `type`, even when the server uses the SSE transport. Here is a full definition for the `mcp_servers` array:

```json
{
  "type": "url",
  "url": "https://example-server.modelcontextprotocol.io/sse",
  "name": "example-mcp",
  "authorization_token": "YOUR_TOKEN"
}
```

All four values are strings. You must supply `type`, `url` and `name`. The fourth, `authorization_token`, is optional and carries an OAuth token for servers that require one.